Drawing an architecture diagram for a crossword publisher's puzzle-checking tool, an engineer sketches one box labelled "container" and puts everything inside it: Claude's decision loop, the shell and the word-list files. A colleague asks whether that is where it all really happens.

The diagram needs two boxes. In Claude Managed Agents (a beta on Claude Platform), every session, or run of an agent, gets its own container, and that container carries out tool work: bash commands, file operations and code. When the agent searches a word list from the shell, edits a grid file or runs a checking script, that happens in the container.

The agent loop does not run there. It runs on Anthropic's orchestration layer. The corrected diagram shows the loop in one box and the per-session container, holding the agent's workspace and its tool execution, in the other.